**Invite links, SIP dialing and tracking sources for a Zoom webinar**

Obtaining a webinar's SIP URI together with its passcode takes a POST, not a GET: the Zoom Meetings API call is `POST /webinars/{webinarId}/sip_dialing`, named `getWebinarSipDialingWithPasscode`. Invite links for a webinar are created with `POST /webinars/{webinarId}/invite_links`, identified as `webinarInviteLinksCreate`. A webinar's tracking sources are retrieved with `GET /webinars/{webinarId}/tracking_sources`, whose operation ID is `getTrackingSources`. The Meetings reference of the partner-built Zoom plugin in Anthropic's knowledge-work-plugins repository includes each of these endpoints.